# Five Misconceptions About the MCP Release Process

SEP-3398 is the Model Context Protocol (MCP) process proposal on release cycles, accepted 2026-10-14. Each belief below conflicts with it. Tier 1 refers to a level in MCP's SDK tiering policy.

**"A late SDK delays the specification."** Publication is not postponed for an individual SDK. A missed beta or stable milestone goes to the Core Maintainers and the SDK Working Group and is disclosed in release guidance. The SDK's tier does not change automatically, since the existing tiering policy still governs that decision.

**"Tier 1 betas must include extensions."** The SDK beta milestone reaches only the features that the tiering policy requires. Experimental features and extensions do not become mandatory for Tier 1 because of it. SDKs outside Tier 1 are encouraged to join the milestone and keep to the tier commitments they already have.

**"SDK support follows the specification."** For Tier 1 the order is reversed: stable support is published before the specification is.

**"The new cycle brings a new version scheme."** Protocol versions stay date-based. What appears on release day is the dated specification, along with release notes, guidance on implementation and migration, and the SDK readiness summary.

**"Open proposals start over."** Upstream pull requests for Specification Enhancement Proposals (SEPs) remain valid under the transition rules, with numbers, discussions, and completed decisions intact. Nobody has to close one and recreate it in a Working Group repository. Two conditions apply. A proposal must gain sponsorship from a Working Group or the Core Maintainer group and join the review queue before its next formal review, and a proposal that was already accepted keeps that status but must still satisfy release-readiness requirements.